**Q: In the multi-agent-swarm Guided setup, each agent can only depend on one other agent from a fixed list, right?**

Both parts of that are mistaken. The multi-agent-swarm launch command, as shown in the command-development skill of Anthropic's plugin-dev plugin for Claude Code, sets `multiSelect: true` on its "Dependencies" question, and that AskUserQuestion setting lets the user select several options. The list is also built from earlier answers, since it holds the agents already defined plus a "No dependencies" choice:

```markdown
Question: "What does [agent-name] depend on?"
Header: "Dependencies"
multiSelect: true
Options:
  - [List of previously defined agents]
  - No dependencies
```

Guided mode, where tasks are created interactively, asks this question once for each agent.